Priya administers Claude for a logistics company, and she has been asked to get rid of one Code Artifact entirely, including every earlier revision of it. She wonders whether she must remove the versions one at a time.

The Claude Compliance API covers this in a single request. Its Delete Code Artifact endpoint is:

```
DELETE /v1/compliance/apps/code/artifacts/{artifact_id}
```

One call permanently deletes the Code Artifact named by `artifact_id` along with all its versions, so Priya needs no loop over revisions. The operation is destructive and cannot be undone, which means she should confirm that she has the right ID before sending it. A 200 response tells her the deletion has been initiated and the Artifact is claimed; removal of the content finishes asynchronously.